`jti_reused` prevention in Workload Identity Federation takes one of two forms, depending on how the workload gets the identity JWT it trades for a Claude API token. A workload that fetches tokens from its identity provider itself should mint a fresh JWT per exchange. A workload relying on `ANTHROPIC_IDENTITY_TOKEN_FILE` should rotate the token in that file well within the minted Anthropic token's lifetime, so each SDK refresh finds a new one. JWTs with a `jti` claim are single-use by default.